Users of the Claude Office add-in cannot trigger a model's AWS Marketplace subscription, because their `ClaudeBedrockAccess` role lacks `aws-marketplace:Subscribe`, `ViewSubscriptions` and `Unsubscribe`. An admin holding those permissions has to invoke each model first, which subscribes it. The other one-time task is a use-case form for Anthropic models, needed per account; an AWS Organization's management account can submit it for its member accounts. The `claude-for-msft-365-install` setup guide says these two steps remain on AWS Bedrock even though serverless models are on by default and the per-model access page is gone.